Settings for retries and time limits can apply at two levels in the Anthropic PHP SDK for the Claude API: across every request a client sends, or on one individual call. The client-wide level is set in the constructor, `new Client(...)`, and the single-call level in a method such as `$client->messages->create(...)`. Both places accept the same named argument, `requestOptions:`, whose value comes from `Anthropic\RequestOptions::with(...)`. Options set this way include `maxRetries`, `timeout` and `streamIdleTimeout`.

```php
use Anthropic\Messages\Model;
use Anthropic\RequestOptions;

$client = new Client(requestOptions: RequestOptions::with(maxRetries: 0));

$result = $client->messages->create(
    maxTokens: 1024,
    messages: [['role' => 'user', 'content' => 'Hello, Claude']],
    model: Model::CLAUDE_OPUS_5_6,
    requestOptions: RequestOptions::with(maxRetries: 5),
);
```